Kenji, a release engineer, is writing a post-release check for his team's Model Context Protocol (MCP) server. He knows how to query the public listing, but he needs to know what a good answer looks like so that he can tell success from failure.

The MCP Registry API (the Registry is currently in preview, so breaking changes may occur) answers a search at `/v0.1/servers?search=<server-name>` with JSON:

```bash
curl "https://registry.modelcontextprotocol.io/v0.1/servers?search=io.github.my-username/weather"
```

```text
{"servers":[{ ... "name":"io.github.my-username/weather" ... }]}
```

The response has a top-level `servers` array, and the metadata of a successfully published server appears inside it. The dots above stand for fields that are left out of the example. Kenji's check should therefore look in the `servers` array for an entry carrying his server's name, the same value as `name` in `server.json`.